Not being in a meeting yet, lacking SDK app permissions, or not being a host or co-host are the three things the Zoom plugin's guide says to examine when a Zoom Windows Meeting SDK feature cannot be reached. The meeting state to look for is `MEETING_STATUS_INMEETING`, permissions are verified in Zoom Marketplace, and certain controllers are limited to hosts and co-hosts. The symptom is a call such as `meetingService->GetMeetingRecordingController()` returning `nullptr`, which the guide attributes to the feature being unavailable for the SDK app type or meeting state.